**Two numbers, never just "matches"**

A volume of 1.6858 in³ from the model, placed beside 1.6858 in³ from a hand calculation based on the drawing, is the example of how an estimating model's check gets reported to an estimator. Both figures are written out even when they agree, and a bare "matches" is ruled out. This side-by-side display is the model's read-back against the hand calculation, which Claude shows for a quote line at Gate 3, the confirmation stop in the Claude for Manufacturing plugin's `rfq-to-quote` skill.